**Comparison: Adding, Linking and Deleting in the Synthflow Connector**

The Synthflow connector in the Claude marketplace works on a user's Synthflow workspace, where AI voice agents for phone calls are built and operated. The table compares the tools for three areas of that workspace by the verb that begins each name.

| Area | Create or add | Attach or detach | Delete |
|---|---|---|---|
| Voice agents | `create_agent` | See the rows below | `delete_agent` |
| Knowledge bases | `create_knowledge_base`, `add_knowledge_base_files`, `add_knowledge_base_item` | `attach_knowledge_base_to_agent`, `detach_knowledge_base_from_agent` | `delete_knowledge_base`, `delete_knowledge_base_items` |
| Phone numbers, phone books and contacts | `create_phone_book`, `create_contact` | `attach_phone_numbers_to_agent_pooling`, `detach_phone_number_from_agent_pooling` | `delete_phone_book` |

One agent tool fits none of the three columns. It is `batch_update_agents_by_filter`, whose name begins with a batch update rather than a creation, a link or a deletion.

Knowledge bases have seven tools in the table, the phone group has five, and agents have three once the batch update is counted. Singular and plural forms matter when reading the names. The attach tool for agent pooling says `phone_numbers`, while the matching detach tool says `phone_number`. Likewise `add_knowledge_base_item` is singular and `delete_knowledge_base_items` is plural.

All three columns involve changing the workspace. The connector both reads Synthflow workspace data and can make changes on the user's behalf. The last column is the one that the listing's safeguard names directly: according to the listing, destructive actions such as deletions are clearly marked and confirmed.